**Limited settings that stopped being limited**

Gareth, who looks after a team's developer tooling, starts Claude Code with only certain settings loaded so that his test runs are repeatable. After he moved one conversation to the background, it behaved as though settings he had excluded were active.

The flag he uses is `--setting-sources`, which restricts the settings sources that load. Before Claude Code v2.1.281, a spawned background session loaded every settings source despite that restriction, which matches his symptom.

Version 2.1.281 made the restriction carry over in two situations: to a session backgrounded with `←` or `/bg`, and to the sessions dispatched from agent view, the research preview screen for managing background sessions. On v2.1.281 or later, Gareth passes `--setting-sources` at launch as usual, and the sessions he backgrounds or dispatches from there keep the same limit.